**Auto mode's server-side classifier review on self-hosted runners**

Server-side classifier review is a part of Claude Code's auto mode that may or may not reach sessions on self-hosted runners, the processes that execute cloud sessions inside your network. Without it, an auto mode session can stop to ask for approval, have actions denied, or fall back to classifier requests that some accounts are billed for. Checking whether it arrives requires v2.1.341 or later on the runner and in the session. Self-hosted environments are in public beta on Team and Enterprise plans.